Read-only access to the prediction market data behind a data vendor's commercial products is what one connector in the Claude marketplace says it offers. By the listing's account, Claude gets the same data that those products are built on. The vendor is Lukka, a digital-asset data company whose clients are institutional, and the connector is Lukka Prediction Markets Data MCP.